Changing how a Zoom whiteboard is shared goes through the Update whiteboard share setting API. Two classic OAuth scopes carry that API in the reference file of the Zoom plugin for Claude, which lives in anthropics/knowledge-work-plugins. For a person's own whiteboard sharing settings the scope is `whiteboard_share_setting:write`, and for the sharing settings of the account it is `whiteboard_share_setting:write:admin`.